Why does Oleg's hook work for him and fail for a colleague? He wrote a session name in the settings file without quotation marks, she wrote it with them, and his script compared the value with the quotes still attached. YAML allows both `field: value` and `field: "value"`, so a bash script that parses frontmatter from a Claude Code plugin settings file has to cope with either form. The plugin-settings reference of the plugin-dev toolkit handles this by stripping surrounding quotes:

```bash
sed 's/^"\(.*\)"$/\1/'
```

The multi-agent-swarm hook appends it to the end of its field extraction:

```bash
COORDINATOR_SESSION=$(echo "$FRONTMATTER" | grep '^coordinator_session:' | sed 's/coordinator_session: *//' | sed 's/^"\(.*\)"$/\1/')
```

Quoted and unquoted values then produce the same string for both of them.